# Tokens, latency and payload: three separate costs of Claude's web fetch tool

Every request that lets Claude fetch a webpage or PDF through the Messages API spends three different things, and the web fetch tool has a different parameter for each. Mixing them up leads to tuning the wrong setting.

**Input tokens.** Fetched text enters Claude's context window, and `max_content_tokens` caps how much of it does. Text beyond the value is truncated. Treat the number as approximate, since the real input token count can land slightly off it. Binary content, PDFs included, is not subject to this cap.

**Latency.** The tool may answer from a cache, because `use_cache` is `true` unless you change it. Setting it to `false` (possible from `web_fetch_20260309` onward) forces a fresh fetch and makes the fetch slower. Accept that delay only for a user's explicit request for fresh content or for a rapidly changing source.

**Response payload.** From `web_fetch_20260318` onward, `response_inclusion` decides whether certain fetch blocks are returned to you. The default, `"full"`, returns them. With `"excluded"`, fetches consumed by a code execution call that completed in the same response are dropped. The token count stays the same: Claude reads what the code printed or returned, not those nested blocks.

| Goal | Parameter |
|---|---|
| Fewer tokens from long text pages | `max_content_tokens` |
| Fast versus fresh | `use_cache` |
| Smaller API response | `response_inclusion` |

While tuning, read the response's `usage` field. Token counts sit at its top level, and the number of fetches is `web_fetch_requests` inside `server_tool_use`:

```json
"usage": {
  "input_tokens": 25039,
  "output_tokens": 931,
  "server_tool_use": {
    "web_fetch_requests": 1
  }
}
```